**Does an empty `thinking_delta` mean the block has no text?**

*My parser for Claude Messages streams sees `"thinking": ""` and discards the block as malformed. Safe?*

No, empty thinking deltas are valid. The thinking display setting decides what text these events carry. Under `"omitted"`, or the beta `"updates"` value, a thinking block that holds reasoning still sends one or more `thinking_delta` events whose `thinking` string is empty, followed by its signature:

```sse
event: content_block_delta
data: {"type": "content_block_delta", "index": 0, "delta": {"type": "thinking_delta", "thinking": ""}}
```

An empty first delta also proves nothing about what follows, because a block that does have text can open with empty deltas too. Keep reading the block, append whatever text arrives, and expect the `signature_delta` just ahead of `content_block_stop`.